Two siblings, both on Claude Pro, are comparing notes while planning a family reunion. Ben's message box still shows "Chat" and "Cowork" options, while Nora's doesn't. They did similar work over the weekend, yet Ben thinks his allowance shrank by a slightly different amount, and he has been guessing from memory.

Each of them can see the real figure in Settings > Usage, which shows current usage. A small gap between them is possible, too. Nora has the new Claude experience that merges Claude Cowork and chat, and Ben doesn't have it yet, because the rollout happens in stages even within one plan. While it rolls out, usage may be measured slightly differently for accounts that have the new experience and accounts that don't. Ben doesn't need to do anything to enable it.